Some projects pair direct Messages API calls with Managed Agents and want Claude's thinking, the reasoning it does before replying, in both places on a single platform. Of the seven platforms that support thinking, three list it as available for both APIs, each with all Claude models. One is Anthropic's own API, one is on AWS and one is on Google Cloud. By name, they are the Claude API, Claude Platform on AWS and Claude Models on Google Cloud (Anthropic managed).